Following a merger, an IT director has inherited security tools from several different makers and wonders whether one provider could work across all of them. eSentire is building toward that, according to Anthropic's case study on the managed detection and response company. Its Atlas platform, which uses Claude for autonomous threat investigations, is expanding to ingest and respond across any security technology a customer runs, regardless of vendor stack. Each new integration deepens both the investigative context and the response capabilities available to every investigation. "We're building a platform where every security signal, regardless of vendor, gets the same depth of analysis and quality of outcome," said Dustin Hillard, CPTO of eSentire. The expansion is described as work in progress.